**When a Claude Managed Agents loop exits before the agent has finished**

A Python program iterates over session events, the loop ends with no exception, and yet the agent's turn is still in progress. This is possible behavior for the SSE (server-sent events) connection, alongside outright failures. The signal to stop is a status event that closes the turn, such as `session.status_terminated` or a `session.status_idle` whose stop reason isn't `requires_action`. Until one has been read, the program should call the beta method `client.beta.sessions.events.stream` again.